A preserved-thinking migration adapts a harness, the code that builds Claude API requests, to models such as Claude Fable 5.2 that check each replayed `thinking` block against the conversation that produced it. The migration is only needed when the harness changes something already sent. If earlier turns, the top-level `system` prompt and the tool list all stay the same between requests, with no indirect changes either, there is nothing to migrate and the work stops there.